After each tournament, an esports league audits its saved chat logs with `claude-haiku-4-5-20251001` on the Claude API. The developer already places several chat lines in each prompt and now wonders whether to pack in as many as possible, since the audit is not time-sensitive.

Putting multiple messages in one prompt is batch moderation, and its size involves a trade-off. Larger batches can lower costs, but they might also lead to a slight decrease in quality. Finding the optimal size for a particular application might require experimentation.

The league can run the same set of chat lines at a few different sizes and compare cost against moderation quality, using metrics such as precision and recall. While testing larger groups, the developer might also need to increase `max_tokens` so that longer responses fit.